**`New`, `Get` and `Update` on `client.Beta.Deployments` (Go)**

`client.Beta.Deployments.New` creates a deployment by sending POST /v1/deployments, and it needs only a context and an `anthropic.BetaDeploymentNewParams` value. `Get` and `Update` add a `deploymentID` argument and address /v1/deployments/{deployment_id}, the first with GET and the second with POST. Every one of these beta methods in the Anthropic Go SDK returns `*anthropic.BetaManagedAgentsDeployment` and an error.

```go
// newParams:    anthropic.BetaDeploymentNewParams
// getParams:    anthropic.BetaDeploymentGetParams
// updateParams: anthropic.BetaDeploymentUpdateParams
created, err := client.Beta.Deployments.New(ctx, newParams)
fetched, err := client.Beta.Deployments.Get(ctx, deploymentID, getParams)
updated, err := client.Beta.Deployments.Update(ctx, deploymentID, updateParams)
```